**Tool use and result balance: what it ensures**

Tool use and result balance is the Model Context Protocol (MCP) sampling rule that every tool use requested by the model gets a matching tool result in the next user message. It ensures three things: tool uses are always resolved before the conversation continues, provider APIs can process multiple tool uses concurrently and fetch their results in parallel, and the conversation keeps a consistent request-response pattern. Sampling, which lets servers request LLM output via clients, is deprecated as of protocol version 2026-07-28. New implementations SHOULD NOT adopt it, and existing ones SHOULD migrate to LLM provider APIs.